When nothing picks up work in a self-hosted Claude Managed Agents (beta) environment, the affected session doesn't fail; it remains queued. Two numbers help with the diagnosis: how many items are waiting to be claimed, and how many workers have polled within the past 30 seconds. They are the `depth` and `workers_polling` fields returned by `GET /v1/environments/{environment_id}/work/stats`, which the CLI exposes as `ant beta:environments:work stats`. Call it from outside the worker host with your organization API key.